**Where the cache marker goes**

Aisha maintains a homework-help chatbot on the Claude API and resends the whole conversation on each call. She wants repeated history to cost less but is unsure which message to mark for prompt caching.

The Python helper `add_cache_control(messages)` in the Claude Cookbook recipe "Session memory compaction" (January 2026) shows one pattern. It finds the last user message, wraps every message's text in a content list, and sets `cache_control` on that last user message alone, matching the standard API call pattern:

```python
def add_cache_control(messages: list[dict]) -> list[MessageParam]:
    cached_messages: list[MessageParam] = []
    last_user_idx = None
    for i, msg in enumerate(messages):
        if msg["role"] == "user":
            last_user_idx = i
    for i, msg in enumerate(messages):
        content = msg["content"]
        text = content if isinstance(content, str) else content[0]["text"]
        content_block: TextBlockParam = {"type": "text", "text": text}
        if i == last_user_idx:
            content_block["cache_control"] = {"type": "ephemeral"}
        cached_messages.append({"role": msg["role"], "content": [content_block]})
    return cached_messages
```

Both types are imported from `anthropic.types`.